**Setting permission rules or environment variables for a mod**

To get permission rules enforced on tool calls in Claude Code, put them in a settings file. Environment variables have two routes: the `env` entries of a settings file, or a call to `$.env.set` from the mod. One route fails for both purposes. When a mod supplies rules or `env` as its answer while Claude Code reads settings, tool calls aren't checked against the rules and no variables are created. That ineffective route is the `settings.read` hook.